A Microsoft 365 administrator has already written rules that limit what Microsoft Copilot can use. He expects Claude to follow them once the company's tenant is connected, and he worries that colleagues will lose access to their own files.

Neither happens with sensitivity label blocking, in beta for Claude Enterprise plans. The feature only compares Microsoft Purview sensitivity labels with the list the organization keeps in Claude. It doesn't evaluate Purview data loss prevention policies or policies set for Microsoft Copilot. For a label to be blocked, an Owner or Primary Owner has to add it under "Blocked sensitivity labels" in Organization settings > Data and privacy.

People's access in Microsoft 365 stays the same. Label blocking limits what Claude can work with, and colleagues can still open the content in Microsoft 365.